Teams that want to define their Anthropic organization and their Claude Managed Agents resources as code can do so in Terraform, using the Anthropic Terraform provider. One caution applies before adopting it: the provider is a public beta, which Anthropic describes as "beta pre-release software." A configuration written for it today may need edits later, because Anthropic says further development may bring breaking changes.